Inviting a new rep, adjusting a rep's product access, and offboarding a rep from all LeanData pools are the three ways an admin can manage BookIt users by asking Claude. The Claude marketplace lists these abilities as part of the LeanData MCP, the plugin that lets Claude work with LeanData conversationally.